Twenty-five hidden issues were flagged by the first automated monitoring sweep at etoro, and no user had noticed any of them yet. That figure comes from Anthropic's customer case study on etoro, the social trading and investing platform. The same account records same-day delivery: when one of the company's teams requested a capability that did not yet exist, an etoro agent shipped it that day. The company's internal agents have Claude Code at their center.